Logging Claude's replies as JSON, the developer of a gardening-advice app in Ruby spots a field that isn't among the documented response properties. Their workaround converts each response to a string and parses it again just to reach that one value.

The Anthropic Ruby SDK offers a direct route: bracket syntax on the response object, with the property name as a symbol.

```ruby
anthropic = Anthropic::Client.new
message = anthropic.messages.create(
  max_tokens: 1024,
  messages: [{role: "user", content: "When should I prune roses?"}],
  model: :"claude-opus-5-6"
)

puts(message[:my_undocumented_property])
```

Here `my_undocumented_property` stands for the real field name. This works because all parameter and response objects inherit from `Anthropic::Internal::Type::BaseModel`, which gives access to every field, including unknown ones, through `obj[:prop]`. Pattern matching such as `obj => {prop: prop}` destructures known fields, so brackets are the tool for an undocumented one.